**Claude Managed Agents in the Anthropic PHP SDK, April to August 2026**

The Anthropic PHP SDK (`anthropics/anthropic-sdk-php`) first supported Claude Managed Agents (CMA) in version 0.12.0, dated 2026-04-08. The features built on that support arrived over the following four months.

Memory came first, entering public beta with 0.17.0 on 2026-04-23. Two weeks later, 0.20.0 (2026-05-06) brought four additions together: multiagents, outcomes, webhooks and vault validation. Version 0.23.0 (2026-05-19) added self-hosted sandboxes and shipped sandbox helpers with them. On 2026-06-09, version 0.29.0 added deployments and environment variable credentials.

A larger batch landed on 2026-06-30. Version 0.34.0 added event delta streaming, agent overrides, reverse pagination and vault credential injection scoping. It also added webhook events for agents and for deployments. The webhook features therefore have two dates: webhooks themselves arrived in 0.20.0, while the agent and deployment events arrived in 0.34.0.

July extended both configuration and streaming. Version 0.38.0 (2026-07-22) added Managed Agents support for model effort, initial session events and threads delta streaming. Delta streaming likewise has two dates, with events covered from 0.34.0 and threads from 0.38.0.

Version 0.41.0 (2026-08-06) added support for session budgets, the advisor tool, pinned inference location and the auto-loading of skills from GitHub. The advisor tool had an earlier history in the PHP SDK, because 0.13.0 (2026-04-09) had introduced it as a beta tool.

A PHP project that uses several of these features takes the latest release among them as its minimum. Self-hosted sandboxes (0.23.0) combined with session budgets (0.41.0), for example, call for 0.41.0 or later.